**Worked example: judging requests against the EFS review role**

A platform engineer is reading the review role (`anthropic-efs-${RoleDigest}-review`) in the Amazon S3 template for a customer-held bucket with Enterprise Frontier Safeguards (EFS) on Claude Platform. She tests her understanding with sample requests. Each session carries a source identity, the label Anthropic sets for the session's job, which AWS CloudTrail records.

| Source identity | Request | Result |
|---|---|---|
| `anthropic-efs-review-cases` | Put to `review-cases/`, SSE-KMS with the stack's key, no `If-None-Match` | Allowed |
| `anthropic-efs-review-cases` | Put to `review-notices/`, same encryption, no `If-None-Match` | Not allowed |
| `anthropic-efs-review-responses` | Put to `review-summaries/` with the header but without naming the key | Not allowed |
| `anthropic-efs-review-responses` | Get from `review-cases/` | Allowed |
| `anthropic-efs-review-cases` | Put to `review-responses/` | Not allowed |
| `anthropic-efs-review-removal` | Delete a version in `review-summaries/` | Allowed |
| `anthropic-efs-review-removal` | Get from `review-cases/` | Not allowed |

The first three rows follow from the write rules. All writes need SSE-KMS with the stack's KMS key named, and only summaries and notices additionally need `If-None-Match`.

Row four shows that the cases and responses identities are not confined by their names: each holds every grant on the role apart from the removal ones. Row five fails because the customer's responses can be read and listed but never written, changed or deleted. Transcripts cannot be read through this role at all.

The last two rows concern removal. Deleting belongs to `anthropic-efs-review-removal` alone, and in S3 it can do nothing except list versions and permanently delete under `review-cases/`, `review-summaries/` and `review-notices/`.